# Troubleshooting: a `tools/call` that doesn't finish normally

This entry applies to Model Context Protocol (MCP) version 2026-07-28. A client invokes a tool by sending `tools/call` with the tool's `name` and `arguments`. In the specification's successful example, the result carries `"resultType": "complete"`, a `content` array with items like `{"type": "text", "text": "..."}`, and `"isError": false`. Two other situations need different handling.

## Symptom: no response arrived

A lost response doesn't mean the tool never ran. The server may already have executed it, and sending the call again can repeat its effects. Check the tool's annotations before retrying: `readOnlyHint` and `idempotentHint` can help a client judge whether a second attempt is safe. That guidance applies to tools from trusted servers.

## Symptom: the result has `"resultType": "input_required"`

The server has returned an `InputRequiredResult`, which it MAY do when it needs additional input before the call can be completed. This follows MCP's multi round-trip requests mechanism. Inspect `inputRequests`, an object of named requests. The specification's example has one named `github_login`, with `"method": "elicitation/create"` and params `"mode": "form"`, `message` and `requestedSchema`. A `requestState` string sits beside it.

Resend `tools/call` with `name` and `arguments`, adding these fields to `params`:

```json
{
  "inputResponses": {
    "github_login": {
      "action": "accept",
      "content": { "name": "octocat" }
    }
  },
  "requestState": "eyJsb2NhdGlvbiI6Ik5ldyBZb3JrIn0..."
}
```

Two details are worth checking on that retry. The client includes `requestState` if the server provided one. The JSON-RPC `id` MUST differ from the initial request's `id`, so a call first sent as `"id": 2` goes out again under another value, such as `"id": 3`.